**Signature of `voyageai.Client.embed`**

`voyageai.Client.embed` is the method in Voyage AI's Python package that turns texts into embeddings. Anthropic's Claude Cookbooks embeddings guide gives its specification as:

```python
voyageai.Client.embed(texts : List[str], model : str = "voyage-2", input_type : Optional[str] = None, truncation : Optional[bool] = None)
```

`texts` is a list of strings and `model` is the model's name. The guide recommends two models, `voyage-2` (the default) and `voyage-code-2`. The remaining arguments, `input_type` and `truncation`, are optional and default to `None`.